One working CA plus one that expired long ago is enough to fill a Claude Enterprise MCP tunnel, if nobody revoked the old certificate authority (CA) certificate. The count covers all unrevoked CA certificates, expired or not, against a maximum of 2. Tokens are tallied in the same manner: lapsed connect tokens and setup tokens go on counting toward their maximums of 20 each until revoked. For CAs, the symptom is a failing setup or the claude.ai message "Limit of 2 certificates reached".